**The `Autocompact is thrashing` error in Claude Code**

`Autocompact is thrashing: the context refilled to the limit...` is a Claude Code error about automatic compaction, which reduces the size of the context. The message does not mean compaction failed. Compaction succeeded, but the context went straight back to the limit, and this repeated several times in a row. A large file or a large tool output is one cause of the repeated refilling.